Priya, a data analyst, got a loaner laptop with an older copy of Claude Code. She signed in with her claude.ai account, yet the spreadsheet-cleanup instructions that she had enabled on claude.ai never showed up in her terminal.

The version is the first thing to check. Claude Code syncs skills, the reusable instructions enabled for a claude.ai account, into terminal sessions only on v2.1.273 or later. On a supported version, a terminal session signed in with a claude.ai account downloads the account's skills in the background when the session starts, so Priya has nothing to copy by hand. She moves the laptop to v2.1.273 or later, starts a new signed-in session, and runs `/skills` to look for her skill under the `claude.ai sync` label.